Which tool servers have teams hooked up to Claude Code? An online grocer's developer-experience lead hopes to answer that by scanning exported conversations for setup details, and finds none.

Compliance API transcripts of local sessions (those on users' machines, in Claude Enterprise organizations) don't carry that information. MCP server configuration and tool definitions aren't part of the transcript, thinking blocks are never included, and the system prompt is never returned. Tool calls that were actually made do appear, so the lead can count usage but can't list configuration.

A marker message stands in for the system prompt, normally once for each session:

```json
"provenance": { "type": "synthetic_marker" },
"content": [
  { "type": "text", "text": "[system prompt content not shown]", "truncated": true }
]
```

A session with no available content carries no marker, so the scanning code shouldn't require one.